`card_markdown` is the trial card that Claude writes under the `trial_checklist_condense` prompt in the Clinical Trial Forecast skill. It may run to no more than 250 words. The prompt asks that it be "packed with numbers, because cards are what later agents search." The card is the short companion to the longer analysis document written for the same trial.